A command that Claude Code's Bash sandbox blocks can end up succeeding anyway if Claude asks to retry it outside the sandbox and the permission mode approves the request. For that reason, testing whether sandboxing works has to happen in the Manual permission mode, where you can answer **No** to any unsandboxed retry. Open Claude Code in a sandboxed project that isn't your home folder, then have Claude run two probes that a working sandbox blocks, one writing a file into the home folder and one contacting a website:

```bash
touch ~/sandbox-probe
curl --noproxy '*' https://example.com
```